**Where to learn refusal fallback for Claude Fable 5**

Developers working with Claude Fable 5 on Claude Platform may need to recognize when a request has been refused and hand it to a different model. They may want that handoff on the server, or they may prefer it in the SDK. Anthropic's cookbook addresses both options in one guide, titled "Classifier fallback and billing for Claude Fable 5".